"Security review" is the label Claude for Google Workspace (beta) shows on approval prompts for three actions: inserting an image from a web address, adding a link, and removing anyone's access. Claude stops and asks before each of these no matter which sidebar mode is active, "Ask before edits" or "Accept all edits." These prompts offer no "always allow" option, so approval cannot be granted permanently.